**RPG Maker Helper by oasis-b: an overview**

RPG Maker Helper is a plugin by oasis-b that is listed in the Claude marketplace. It is aimed at people who build games in RPG Maker MV or RPG Maker MZ. With the plugin added, Claude can explain such a project and find its bugs. Its coverage spans five parts of a game: events, switches, items, maps and plugins. The explanations use the words of the editor. The plugin is read only.

The package has one skill and five commands. The skill is named rpg-maker-helper, and the commands, each written with a leading slash, are `/bug-hunt`, `/explain-map`, `/plugin-audit`, `/trace` and `/world-map`.

The skill's description sets out when it should be used. It applies when a user is working on an RPG Maker MV or MZ game, and when that user asks how something in their project works. It also applies to a question about why an event, door, quest or switch does not do what the user expects, and to a request to have bugs found.

For that last need there is also a dedicated command. `/bug-hunt` finds bugs in the RPG Maker project and then explains how to fix each one in the editor. Its output is a set of findings with an explanation of the repair for each, which fits a plugin that is read only.